**Calling beta Claude API resources from the command line**

Working with a beta resource through the `ant` CLI doesn't require setting the `anthropic-beta` header by hand. The CLI attaches the header that fits the resource whenever the command starts with the `beta:` prefix, which covers agents, sessions, deployments, and environments, among others. Listing the events of a session looks like this:

```bash
ant beta:sessions:events list --session-id session_01...
```

A developer who wants something other than the default header, such as a different schema version, passes `--beta <header>` to replace it.